**Tracing how an existing feature works**

Understanding a feature that already exists in a codebase can be done by following its execution paths. Such a trace looks at where the code is entered and which calls follow, how data flows and is transformed, which architecture layers and patterns are involved, what dependencies and integrations exist, and how the implementation works in detail. Anthropic's Feature Development Plugin, which supplies the `/feature-dev` command, assigns this deep analysis to its `code-explorer` agent.